With a first job interview a week away, a recent graduate has no idea what to wear and does not know which product names to search for. On JCrew.com she can use Style Advisor, J.Crew's AI stylist built with Claude, which launched on November 12, 2026. She describes what she needs in her own words; an outfit for a first job interview and an outfit for a beach wedding are both examples of the requests it takes. Style Advisor answers with complete looks drawn from J.Crew's own photo shoots. If the first suggestions are not quite right, she can keep refining from there. Anthropic's article about the launch describes this back-and-forth as turning shopping into a visual conversation.